**I set both byte limits to `-1` on the Compliance API remote session messages endpoint, yet some tool blocks are still `truncated: true`. What do these blocks contain, and can I get the rest?**

Not if it was withheld. `truncated` is true whenever a call's arguments or result are withheld, whatever `tool_use_input_max_bytes` or `tool_result_max_bytes` you send. Passing `-1` only requests the server maximum for shortened content.

A `tool_use` block has `id` (like `toolu_01AbC...`, or null), `name`, and `input`, the arguments as a JSON-encoded string. A `tool_result` block has `name`, `tool_use_id` (the call it responds to, or null), `is_error`, and `content`. That `content` array holds only text items; non-text item types are omitted.